The Prometheus setup in Kashyap Coimbatore Murali's Claude Code ROI guide starts by fetching configuration files and launching the monitoring stack. It takes two commands, one to clone the configuration repository and one to start the stack with Docker Compose:

```bash
# Clone the configuration repo
git clone https://github.com/katchu11/claude-code-guide
docker-compose up -d
```

After this step, the guide configures Claude Code to send its metrics to Prometheus.